**Expected audience and the client assertion**

**Expected audience** is the app's value that the client assertion must be issued for. The client assertion is a JWT from the developer's identity provider, used on Linked billing requests to `auth.claude.com`. Linked billing is in beta on the Claude API. The federation JWT, part of the operator service account's settings for SDK and CLI calls, usually requires another audience. For that reason the tokens go in separate files: `CLIENT_ASSERTION_FILE` names the client assertion's file, and `ANTHROPIC_IDENTITY_TOKEN_FILE` names the federation JWT's file.